Players of a text adventure keep a single campaign going for weeks with an AI game master built on Claude Managed Agents. The developer would like to mark the points in the campaign log where the long history was condensed, and has been guessing at them from a running word count.

Guessing is unnecessary, because the platform announces the moment. When the conversation history is summarized so that it fits the context, an `agent.thread_context_compacted` event is emitted. Its `pre_compaction_tokens` value tells the developer how much was squeezed.

The game's backend can watch for that event type on the session stream, `GET /v1/sessions/{id}/events/stream`, or find it by polling `GET /v1/sessions/{id}/events`. Storing the event's `processed_at` timestamp with `pre_compaction_tokens` gives the log both the time of each summary and its scale.